Claude Opus 5.5, with the model ID `claude-opus-5-5`, was added to Claude Code in version 2.1.280. Claude Code is Anthropic's agentic coding tool for the terminal and IDE. That release made Opus 5.5 the default Opus model. The model has a 1M context window and was listed at $4/$20 per Mtok (million tokens), with cache reads at $0.20/Mtok. Cache-read prices differ by model, so the $0.20 figure belongs to Opus 5.5 specifically.